**The `allowAllClaudeAiMcps` managed setting**

`allowAllClaudeAiMcps` is an enterprise managed setting that Claude Code added in version 2.1.149, released May 22, 2026. Its effect was to load claude.ai cloud MCP (Model Context Protocol) connectors alongside `managed-mcp.json`, so that both sources of MCP servers could be used together.